To watch a briefing agent hand off its research and fact-checking instead of searching for itself, use Stage 2 of the Agent SDK workshop's guided demo (Claude Agent SDK, Python). At that stage the `claude-sonnet-4-6` main agent acts as a coordinator: one worker named `researcher` gathers company information, and another named `fact_checker` confirms important claims before the briefing includes them. The console shows this as `Task` tool calls. You get there by editing `config.py` so that tools remain enabled and the sub-agent switch is true, then running `./workshop demo` again.

```python
ENABLE_TOOLS = True       # keep this on
ENABLE_SUBAGENTS = True   # Stage 2
```